Anyone who planned to resume a conversation in a terminal had a reason for caution after 2026-12-01: deleting the local Code session in Claude Desktop v18.19841.1 could make resuming impossible. The risk extended to conversations already continued in a terminal and to ones brought into the app through resume or import. The same release let Delete offer to delete closed side chats that belonged to the session.